**Q: I got the impression Anthropic gave Intercom hands-on engineering help, beyond access to the model. Did it?**

Yes. Pedro Tabacof, Staff Machine Learning Scientist at Intercom, said in Anthropic's case study on the company, "The partnership with Anthropic was excellent because we had very good solutions engineers who shared important expertise." The case study says this collaboration helped Intercom optimize its implementation of Claude, which powers its AI support agent Fin. It also credits the collaboration with unlocking new capabilities, naming three: personalized answer length and tone, policy-aware responses, and sophisticated conversation analysis. That partnership was one of the three factors behind Intercom's choice of Claude.